**Design note: choosing addresses for MCP resources**

*Context.* Our MCP server books meeting rooms, and we are adding event agendas to it as resources, which are pieces of data that a person can attach to a message in Claude Code or the Claude app. Every resource needs an address. Developers call this address a URI. In the MCP Python SDK it is passed to `@mcp.resource()` on the line above the function that returns the data.

*Who picks the address.* The author of the MCP server does. The address doesn't have to match anything in the system that stores the data. Our function fetches the agenda from the booking system path `/events/spring-workshop/agenda`, while the resource itself is called `agenda://spring-workshop`.

*How the address starts.* The MCP specification says that a resource's address should begin with something other than `https://`. The one exception is data that an app could fetch straight from the web without the MCP server. Our agendas are obtained through the server, so the exception doesn't apply. We chose `agenda://` because the data is an agenda.

*One address, one piece of data.* A function with a fixed address returns only the data for that address. In version 2 of the MCP Python SDK, the spring workshop resource starts like this:

```python
@mcp.resource("agenda://spring-workshop", mime_type="text/markdown")
async def spring_workshop_agenda() -> str:
```

This function serves the spring workshop's agenda alone, and `mime_type` labels that agenda as Markdown. When the planners schedule another event, we will write a second function and give it an address of its own.